Translating song lyrics well takes deliberation, so Tomás bumped the reasoning allowance in his subtitle tool from 3,000 to 6,000 tokens. He left `max_tokens` at 5,000. His next call to Claude Opus 4.5 (`claude-opus-4-5-20251101`) on the Claude API failed with a 400 `invalid_request_error` whose message begins:

```text
`max_tokens` must be greater than `thinking.budget_tokens`.
```

His tool uses extended thinking, a deprecated setting that fixes Claude's thinking budget with `budget_tokens`. This error means the budget is equal to or larger than `max_tokens` while interleaved thinking (thinking after tool results) isn't in effect, and it appears only in that situation. Tomás has two ways out. He can raise `max_tokens` above 6,000 and keep the deeper budget, or he can lower `budget_tokens` under 5,000, staying at 1,024 or more.